`initialUserMessage` is a string field that a Claude Code SessionStart hook can return in `hookSpecificOutput`. Claude Code uses it as the first user message in non-interactive mode with the `-p` flag and in Agent SDK, VS Code extension, and cloud sessions. A prompt that you pass as well still gets sent: it follows as the next turn. When a plugin's hook supplies the field, the plugin has to be installed before the session starts.

```json
{
  "hookSpecificOutput": {
    "hookEventName": "SessionStart",
    "initialUserMessage": "Summarize the uncommitted changes"
  }
}
```